What gets repeated decides which resource a Claude Code skill should bundle. Table schemas and relationships that must be rediscovered for every BigQuery query go in a reference file, such as `references/schema.md` in a `big-query` skill. Boilerplate HTML/React project files become an asset template, such as `assets/hello-world/` in a `frontend-webapp-builder` skill. Code that would otherwise be rewritten becomes a script, such as `scripts/rotate_pdf.py` in a `pdf-editor` skill. All three planning examples come from the plugin-dev plugin's skill-development skill.